`api_key_not_restricted_to_organization` is a Compliance API error code, returned in `error.details.error_code` on a 400 of type `invalid_request_error`. It occurs when the key was created in a linked Claude Console organization with Enterprise Frontier Safeguards before the Compliance API turned on for that organization alone. A key from that period can cover every organization under the parent. Create a new Console Admin API key in that organization, which is restricted to it, and resend.